Claude Fable 5.2 alone both outscored and undercut Claude Fable 5.1 alone when the two ran at matching effort levels on Anthropic's internal defect-search benchmark on Claude Managed Agents. At `low` it gained 3.6 points of mean F1 for 32% less cost. At `medium` the gain was 3.8 points for 37% less, and at `high` it was 6.1 points for 21% less. The Claude Fable 5.2 runs took place before its release.